An iOS user who signed up for Claude Pro, Max, or Ultra in the app and wants to unsubscribe begins at the side menu. At its bottom is a gear or the user's initials, and tapping it leads to "Billing". The option to choose there is "Manage subscription", which brings up the prompts that complete the cancellation in Claude for iOS.